**Q: I'm new to protein design and hoped the Binder Gauntlet guide would teach me as I go. Will it?**

It won't. The guide for Anthropic's `binder-gauntlet` skill states that it does not teach protein design. It is written for protein engineers, computational biologists and structural biologists in discovery groups who already know what a binder campaign involves and want to run the full design, screen and check loop with the reasoning written down. Three abilities are expected of you. You should be able to read a protein structure. You should be able to interpret ipTM, pLDDT and interface predicted-aligned-error scores, which are confidence measures from structure prediction. And you should be able to judge the result yourself, because a confident prediction does not prove that a design binds.